**Four kinds of help a skill can carry**

When Claude needs a multi-step procedure for a given domain, a skill (a self-contained package that extends Claude's capabilities) supplies it as a specialized workflow. Instructions for a particular file format or API count as a tool integration. A company's own knowledge, schemas and business logic fall under domain expertise, and the scripts, references and assets that support complex and repetitive tasks are bundled resources. These four categories come from the skill-creator guide in Anthropic's financial-services repository.